Listing `review-cases/` at the top level of a Google Cloud Storage Case bucket points at the wrong place if the bucket was set up with the Terraform file from the Claude Console. Paths there begin with a folder carrying your Anthropic organization ID. A job that alerts on new Safety Cases, Anthropic's investigation requests in Enterprise Frontier Safeguards (beta), and on new Safety Notices should therefore check `<organization ID>/review-cases/` and `<organization ID>/review-notices/` on a schedule. The JSON API method for that listing is `Objects: list`.